The closing lines of Claude Academy's example nonprofit AI use policy assign ownership and set a review date. They name the policy owner and the Claude account's Primary Owner, each with name and title, and record the executive director who approved the policy along with the date. The organization then commits to revisiting the policy in 90 days. The review comes sooner if Anthropic changes how it handles data or if the organization connects a new system that holds client information.